**`usage` fields as the token source for an eval budget**

The `usage` fields recorded for each eval case supply the token counts used to estimate what an eval hill-climb on a Claude-powered app will cost. Take them from a recent results file and add them up across all cases. When no results file exists, do a small sample run and read `usage` from that. A model-graded eval, where a judge model scores the outputs, also spends tokens on grading, so the judge's calls belong in the same sum.